A wedding photographer wants to send a couple their edited pictures, which sit in one folder in Folder. She would like the link to ask for a password and to stop working after a while. An older link she sent to a former assistant should also be shut off.

The skill that handles this is `folder-sharing`, part of the Folder plugin in the Claude Marketplace. It covers sharing a file or a folder from Folder with a link, and the options it names are anyone with the link, a password, anyone, and an end date. It also covers stopping a link, and where company sharing and invites are set.

Since the skill is meant for when a person asks for a link, the photographer would ask Claude for a link to the folder with a password and an end date, then ask to stop the older one.